A regional freight company wants a record of what happens in its Claude accounts fed into the dashboard its operations team already watches. Dana, the developer, assumes she has to open a sales ticket and wait. She may not need to: Claude Enterprise organizations and eligible standalone Claude Console organizations have self-service access to the Compliance API, whose Activity Feed reports organization events.

What she does need is someone with the right role, and the role depends on where setup happens:

- **Claude Console:** organization admin.
- **claude.ai:** primary owner or organization owner.
- **admin.claude.com:** parent organization owner.

Dana holds none of these roles, so she finds out which product the company uses and asks the matching person to do the setup. For a standalone Console organization, self-service also depends on that organization being eligible.